**Catching shell commands on Windows in a Claude Code hook**

On a Windows machine with the PowerShell tool enabled, PowerShell becomes the primary shell in Claude Code, and Claude sends shell commands through that tool. Those calls have the tool name `PowerShell`, which a hook matching only `Bash` doesn't cover. For a hook meant to examine shell commands whichever of the two tools runs them, list both tool names in the match pattern: `Bash|PowerShell`.